A documentation lead at an insurance firm keeps finding three versions of the same procedure on the team's internal pages, because each author started from a blank document. She also finds finished write-ups that never leave someone's laptop. The `/runbook` skill in Anthropic's Operations plugin has instructions for both problems, and they apply only if a knowledge base connector is connected. The skill refers to that connector with the placeholder `~~knowledge base`. When it is connected, the skill tells Claude to search for existing runbooks to update rather than create one from scratch. It also tells Claude to publish the completed runbook, a step-by-step procedure for a recurring task, to the ops wiki. Without the connector, `/runbook` still works standalone from the context and details she provides. The plugin's CONNECTORS.md file is where to check unfamiliar placeholders and which tools are connected.